Where should a request go if it compacts older turns and later sends thinking blocks back to a model that checks them against the conversation? The answer is the same on Amazon Bedrock, Claude Platform on AWS, Azure-hosted or Anthropic-hosted Microsoft Foundry, Google Cloud (Google managed) and the Claude API. All of them mark compaction and preserved thinking as Beta, on select models, and all of them list exactly one API for it, the Messages API.